**I'm new to Claude's Managed Agents. When I fetch a "deployment run" through the API, what kind of thing do I actually get back?**

You get a `BetaManagedAgentsDeploymentRun` object. The beta Get Deployment Run endpoint, `GET /v1/deployment_runs/{deployment_run_id}`, returns it, and it is a persistent, append-only record of a single deployment execution. One object corresponds to one execution of a deployment, and in the example JSON it identifies itself with `"type": "deployment_run"`.

Its scope is narrow. The record notes whether creating a session for that execution succeeded or failed, and it does no tracking of the session's lifecycle. Treat it as a durable log entry for one execution of your deployment.